A platform engineer adds a second folder to her Claude Code session and asks Claude to run a sandboxed script that rewrites the hooks and agent definitions stored in that folder's `.claude` directory. The writes are refused.

Since Claude Code 2.1.325, the sandbox refuses sandboxed writes to `.claude` settings, skills, agents, commands and hooks in added directories. It already protected these files in the folder where Claude Code was launched, and this version applies the same rule to added directories.

Git can run into the protection too. A `git checkout`, `git stash` or autostash pull that runs in the sandbox may be unable to update protected files such as those in `.claude`. Version 2.1.325 added a note for Claude when that happens, so Claude is told that the files could not be updated.